The plan at a language-tutoring app is simple on paper: each of its 4,000 learners gets a personal recurring agent job that prepares Sunday's practice sheet. Before writing the sign-up hook that creates those jobs, the developer asks whether the platform will accept that many.

By default it won't. The recurring job would be a scheduled deployment, the Claude Managed Agents feature (beta header `managed-agents-2026-04-01`) that creates an agent session each time a cron schedule fires. An organization can have a maximum of 1000 scheduled deployments. The ceiling is counted per organization, and one deployment per learner would need four times that number.

The developer has two routes. One is to contact Anthropic support for more than 1000. The other is to redesign the work so that a single deployment's run covers a whole group of learners, keeping the total at or under the limit.